Opening a pull request with documentation changes is something Claude can do for a Mintlify site, as is restructuring the navigation or updating the site's configuration. Creating and editing pages in correct MDX and component syntax belongs to the same set. These are among the key capabilities that the Claude plugin marketplace listing gives for the Mintlify plugin.